**Q: What does a finished triage from `/ticket-triage` look like?**

The ticket-triage skill in Anthropic's customer-support plugin gives Claude an output template. It opens with a one-line issue summary, the category, the priority with a brief justification, and the product area:

```
## Triage: [One-line issue summary]

**Category:** [Primary] / [Secondary if applicable]
**Priority:** [P1-P4] — [Brief justification]
**Product area:** [Area/team]
```

Five sections follow that header. Issue Summary describes in 2–3 sentences what the customer is experiencing. After it come Key Details, Routing Recommendation, Suggested Initial Response and Internal Notes, in that order. Routing Recommendation names the team or queue and gives brief reasoning for the choice.